**Where's the button to put one of my existing Claude artifacts on my desktop, and will it work for all of them?**

The option is in the Share menu. First update Claude for Mac or Windows, then open the artifact and choose "Install as app" from that menu. It won't work for everything, because some artifacts can't be installed, including Claude Docs, Slides, and Sheets. An artifact that does install becomes a desktop app with its own icon and its own window. Anthropic announced this beta feature on November 24, 2026.